The `ncr-writeup` skill is step 1 of two chains of skills in Claude for Manufacturing. In Chain 2, inspection to CAPA (corrective and preventive action), it feeds `root-cause-capa`. In Chain 5, supplier escape to alternate source, the chain runs on through `root-cause-capa` into sourcing where the cause turns out to trace to purchased material. The skill's metrics are nonconformance closure time and escape response time, which is the clock from detection to customer notified.